Subscribers to a résumé-polishing service get a monthly allowance measured in tokens. The week the service moved from Claude Haiku 4.5 to Claude Haiku 5.5, users began running out early, although they were pasting résumés of the same length as before.

The cause is the tokenizer, the component that splits text into the tokens that get counted. Claude Haiku 5.5 uses the same newer tokenizer as Claude 4.7 and later models. With it, the same text counts as approximately 30 percent more tokens than on Claude Haiku 4.5. A résumé and cover letter that measured 2,000 tokens on Claude Haiku 4.5 would come to around 2,600 on `claude-haiku-5-5`.

The developer should recompute the allowance, along with any length checks or cost estimates that were calibrated on Claude Haiku 4.5 counts. The 30 percent figure is an approximation.